A job that queries many organizations through the Compliance API can spend quota on not-found responses. Take an organization whose Security posture page has been turned off. A request for it returns 404, yet one request is counted on the parent organization's shared limit and one on the endpoint-specific limit. The same double count applies when the feature isn't available to the organization or when the endpoint doesn't serve it. This accounting rule belongs to the Security posture endpoint.